A Rust command-line tool explains compiler output using Claude and should tell users whether a failure happened at the request or partway through the streamed answer. The Anthropic Rust SDK separates the two by type. A failed call returns a `CallError`, and a stream that fails after it starts returns a `StreamError`. Both are in the root of the `anthropic` crate.

| Failure | On the call | In mid-stream |
| --- | --- | --- |
| Error from the Claude API | `CallError::Api(error)` | `StreamError::Event(error)` |
| Client timeout | `CallError::Timeout(error)` | `StreamError::Timeout(error)` |
| Connection failure | `CallError::Connection(error)` | `StreamError::Connection(error)` |

`CallError::Api(error)` matches every error response, while `StreamError::Event(error)` matches an error event sent within the stream. A client timeout means the SDK stopped waiting. The tool matches `CallError` when it sends the request and `StreamError` while it prints the answer.